Each morning, an astronomy club's Python bot fetches a picture from its web page, encodes the bytes, and forwards them to Claude Opus 5.6 for a short explanation. The fetch-and-encode helper is the part that the volunteers least like maintaining.

Because the picture already has a web address, the Claude Messages API can take the address itself. An image block whose `source` has `"type": "url"` references the image by URL, so the script neither downloads nor encodes anything:

```python
import anthropic

message = anthropic.Anthropic().messages.create(
    model="claude-opus-5-6",
    max_tokens=1024,
    messages=[{"role": "user", "content": [
        {"type": "image", "source": {
            "type": "url",
            "url": "https://platform.claude.com/docs/images/vision-example.jpg",
        }},
        {"type": "text", "text": "What is in the above image?"},
    ]}],
)
print(next(block.text for block in message.content if block.type == "text"))
```

The club swaps in its own address and question. Supported image types are `image/jpeg`, `image/png`, `image/gif` and `image/webp`.